**An open-ended chat, and the wait it adds**

The support chat at Samir's appliance store takes whatever customers bring, such as "My blender broke. Can I return it, or is it covered by the warranty?" That question needs articles on two topics.

For a feature that answers questions about anything, letting Claude search suits best. Samir's app gives Claude, through the Claude API, a tool that searches the help center. Claude decides when to search and writes the terms, while the app runs each search. Claude can look up returns and then search again for the warranty, so the answer covers the whole question.

Samir should expect slower replies. Each time Claude asks for a search, his app has to send another request containing what the search found. Even one search takes two requests instead of one, and the customer waits longer.